Kofi leads a backend team and keeps a few scripts in the repository that run when Claude Code is about to use a tool or asks for permission. His developers work in auto mode, and he wonders what happens when Claude edits one of those very scripts.

The scripts are run by his hooks, specifically `PreToolUse` and `PermissionRequest` hooks. Claude Code 2.1.346 changed auto mode to check Claude's edits to scripts that a user's `PreToolUse` and `PermissionRequest` hooks run.

For Kofi, this means that once his developers are on 2.1.346 or later, an edit by Claude to one of those hook scripts is checked by auto mode. The change names those two hook types.